"Who needs to be in the room for this?" asks the project manager of a veterinary appointment scheduler. The product calls Claude from a Google Cloud project, and the company wants Anthropic to recognize that project as its own so that an approved program can apply there.

The job is linking a cloud account, and it divides into three parts:

1. Enter the project's ID in the Verification Portal, the place where organizations request Anthropic's programs.
2. Have an admin of the project run a short setup in Google Cloud.
3. Let the portal check the result.

An admin is essential, since only someone who administers the account can run the setup. The setup opens with a step to check for reasons to wait, so that check comes first in the schedule. When everything succeeds, the project shows as Linked in the portal. AWS accounts and Azure subscriptions follow the same pattern.